A fingerprint comparison shows whether the CA (certificate authority) is active on an MCP tunnel in Claude Enterprise, a check to run when the proxy logs `tls handshake failed` for each request. Print the CA fingerprint and compare it with **Certificates** on the tunnel's page, which an Owner or Primary Owner opens from **Organization settings > Tunnels** in claude.ai. If your own CA was never added, ask an Owner to add it to the tunnel. If the CA was revoked or has expired, replace the tunnel's CA.